Priyanka runs the back-end jobs for a tutoring company, and one of her scheduled scripts talks to Zoom with no user signed in. After a colleague changed the app's settings, she wants to confirm what the script's token is permitted to do.

Her script uses Server-to-Server (S2S) OAuth, and the permissions are called scopes. The OAuth scopes-architecture guide in the partner-built Zoom plugin, kept in Anthropic's knowledge-work-plugins GitHub repository, explains that for S2S OAuth the scopes come back in the token response itself, as one space-separated `scope` string:

```javascript
const { access_token, scope } = tokenResponse.data;
console.log('Scopes:', scope); // "meeting:read user:read recording:write"
```

S2S scopes are configured in Zoom Marketplace, and the token includes all configured scopes, so logging this string shows Priyanka which ones her token carries.